**Finding which storage setting conflicts with a Workspace's user profile**

A Workspace on the Claude platform has to agree with its storage about the user profile: either they share the same one, or neither has any. When the two disagree, the Workspaces API answers with HTTP status 400. To locate the conflict, a caller reads the `field` string in the error's details, which identifies the storage setting at odds with the Workspace's user profile. The error code for this case is `storage_profile_mismatch`.